An app in the Claude Platform OAuth beta does not sign its own proof of identity. It obtains a signed JWT from the developer's identity provider and presents that token as its client assertion. Two things decide whether `auth.claude.com` accepts it: the keys registered for the issuing provider and the settings of the app. This arrangement is a variation of the `private_key_jwt` method from RFC 7523.